**Listing or creating Workspaces on the Claude platform**

To see the Workspaces that exist, or to add a new one, a caller of the Claude platform's beta organization API uses one URL with two methods. Creating a Workspace is done with `POST`, and listing Workspaces is done with `GET`. The operations are named Create Workspace and List Workspaces, and the path they share is `/v1/organizations/workspaces`.

```
Create Workspace: POST /v1/organizations/workspaces
List Workspaces:  GET /v1/organizations/workspaces
```